**Five common mistakes when connecting a terminal to self-hosted Claude Managed Agents**

The correct developer setup is two commands. The first runs from the top of the extracted archive, and the second repeats the same URL in a terminal reserved for this server:

```bash
./cma-server-admin login https://cma.example.com
export ANTHROPIC_BASE_URL=https://cma.example.com
```

**1. Using `http://` for a remote server.** The login requires `https://`. Only `localhost`, `127.0.0.1` and `::1` may use `http://`. The login command opens the identity provider's sign-in page in a browser and then writes the `ant` CLI profile `cma-server`.

**2. Omitting `-listen` when the redirect URI isn't the standard one.** The standard URI is `http://127.0.0.1/callback`. Microsoft Entra ID uses `http://localhost/callback`, so its developers add `-listen localhost:0`. A provider that requires a port has a URI such as `http://127.0.0.1:8123/callback`, paired with `-listen 127.0.0.1:8123`.

**3. Opening a new terminal and skipping the export.** Each new terminal needs the `export` line again. An `ant beta:worker` command that runs without it can send the worker's environment key to `api.anthropic.com`. A key that went there must be replaced.

**4. Running other tools in the reserved terminal.** Claude Code and `docker compose` read `ANTHROPIC_BASE_URL` too, so neither belongs in that terminal.

**5. Leaving `cma-server` as the default profile.** Claude Code can then send the developer's token to the Claude API. A developer who also uses Claude Code has to check that some other profile is the default.